**Q: Which Kubernetes object holds the credentials for our retired beta MCP tunnel? It was a Helm install with default names.**

The install's Secret. With the defaults, it's named `mcp-tunnel` and sits in the `mcp-tunnel` namespace.

Deleting it is the last step in replacing a Claude Enterprise tunnel marked "This is a beta tunnel," so do it after the old install is stopped and the Owner has archived the old tunnel. Repeat it for each Helm install of the old tunnel. Make sure the delete command doesn't name `mcp-tunnel-3`, since that name refers to the replacement install.